An in-house lawyer at a logistics company keeps her contracts and review checklists in a legal knowledge base, but she does much of her daily drafting in Claude. She would like to reach that knowledge base from the same place where she already works.

The GC AI plugin, listed in the Claude marketplace at claude.com/marketplace/plugins/gc-ai, is built for this. It lets a user work in a GC AI legal knowledge base from Claude, and its listing names three activities: uploading documents, running review playbooks, and asking questions grounded in the user's own files. The listing says all of this happens "as you", meaning the plugin acts as the user. To get it, she opens the marketplace page and chooses "Add to Claude", which opens in a new tab.